A historical society is ready to sign up for a genealogy-research assistant on the very day that the vendor's new homepage went to Anthropic for review. The assistant uses Linked billing, the beta Claude Platform OAuth feature that lets customers link their organizations and be billed for the app's requests.

Until Anthropic approves a change to a live app, **Who can link** reverts to **Test users only**. The Claude Console shows the **Test users** list again with the people it held before, and the vendor can add or remove names. Adding the society's contact to that list lets the society link now, with a required monthly spend cap of $50 USD or less. When approval arrives, any eligible customer can link again and the list is hidden. Vendors on invoiced billing skip review, so they never hit this restriction.